To give both Claude and the user something to work from, an agreed outline is first turned into a skeleton of headers with placeholders like "[Content here]" or "[To be written]". Where it is stored depends on the environment. Lacking artifacts, Claude writes a suitably named markdown file, such as `technical-spec.md` or `decision-doc.md`, to the working directory. With access to artifacts, it makes one using `create_file` and shares its link. These scaffold instructions are part of Stage 2 of Anthropic's doc-coauthoring skill in the anthropics/skills GitHub repository.